Devon, a QA engineer at a game studio, wrote a report that counts what came back from built-in tool calls in one thread of an agent session. His totals look too low, and his code matches only the event type `agent.tool_result`.

The call he is using is List Session Thread Events in the Claude API beta reference, which lists a thread's events:

```
GET /anthropic/v1/sessions/{session_id}/threads/{thread_id}/events
```

The reference attaches a warning to it: "The result of a built-in tool call can be a `user.tool_result` event or an `agent.tool_result` event, so handle both." A filter that accepts a single type can therefore skip results that arrive as the other. Devon's fix is to treat both `user.tool_result` and `agent.tool_result` as possible results of a built-in tool call when he reads the list.